A developer who switches a member of an agent's multiagent block from `disabled` to `enabled` in Claude Managed Agents (beta) should send that member's `inline_agents` and `predefined_agents` in the same request. Omitted keys normally keep their stored values when `agents.update()` merges into a `multiagent_20261001` block, but that protection doesn't cover this case. The exception is triggered by a mismatch in `type`: whenever the member sent has a different `type` from the member stored, the whole member is replaced by what was sent.